**Checking that a TypeScript MCP server compiles and works**

To confirm that a Model Context Protocol (MCP) server written in TypeScript compiles, run `npm run build`. To test it, start MCP Inspector with `npx @modelcontextprotocol/inspector`. Projects that use version 2 of the TypeScript SDK have one more check, which is a self-check script, supplied in the v2 guide and run against the built server. These steps make up the TypeScript part of "Build and Test" in Phase 3 of Anthropic's mcp-builder skill, kept in the anthropics/skills repository on GitHub.